A failure drill is planned at a satellite imaging company that holds its own encryption key for Claude Enterprise data. The developer of its transcript archiver must predict what the tool will see while that key is out of reach.

With customer-managed encryption keys, Compliance API local session transcripts (sessions run on users' machines) are encrypted under the organization's key and normally returned as usual. Once the key is disabled, revoked or unreachable, `GET /v1/compliance/apps/sessions/local/{session_id}/messages` answers 503 Service Unavailable for the affected pages instead of transcript content. Those messages are never reported as `not_captured`, so the archiver should record them as unread for now and not as missing.

Listing with `GET /v1/compliance/apps/sessions/local` and retrieving one session's metadata are unaffected. During the drill, the archiver can keep collecting session IDs and queue their transcripts until the key is usable again.